For two weeks, Elena and Claude worked through a launch checklist in one long Slack thread. Then her team shared the channel with an outside printing company. She returns to the thread, mentions `@Claude`, and receives this notice: "This channel is now shared with another organization through Slack Connect, so this thread's earlier session can't continue here."

Sharing the channel with another company made it a Slack Connect channel, and Claude Tag doesn't continue a thread it was already working in before the channel was shared. This holds even when an administrator has turned Claude on in Slack Connect channels by setting **How should Claude work in channels with guests** to **Channel only** or **Full access**.

Elena's fix is to start a new thread in the same channel and mention `@Claude` there. With Claude turned on for that channel, a new thread works.